# Resuming a turn by hand with Resumable Messages

Resumable Messages is a beta feature of the Claude API that lets one assistant turn span several requests. When a long response pauses, the API can return a resumption token, and a later request that carries the token continues the same turn. The SDK can do this automatically. An application that does the work itself sends one request that enables the feature, then returns the token of each paused response until the turn ends.

The opening request needs two things: the beta header `resumption-2026-10-08` and the body field `"resumption": {"type": "enabled"}`. It carries no token, because none exists yet. In the Python SDK:

```python
import anthropic

client = anthropic.Anthropic()

with client.beta.messages.stream(
    model="claude-opus-5-6",
    max_tokens=32768,
    messages=[{"role": "user", "content": "Write a 20,000-word guide to SQL indexes."}],
    resumption={"type": "enabled"},
    betas=["resumption-2026-10-08"],
) as stream:
    response = stream.get_final_message()

print(response.stop_details)
```

The request is streamed, as other long requests are. An application that assembles responses from raw stream events must keep any block that closes with `incomplete: true` out of `content`. SDK users read the final message instead, which exposes the same fields as a non-streamed response.

If the turn pauses, two fields carry what the next request needs. The finished blocks are in `content`, and the token is in `stop_details.resumption`. A pause at the output limit looks like this:

```json
"stop_reason": "max_tokens",
"stop_details": {
  "type": "max_tokens",
  "resumption": { "type": "available", "token": "Er0BCkYIBxgC..." }
}
```